A workplace administrator is rolling out Claude's browser help to an Enterprise team, some of whom use a different Chromium-based browser, and she wants it working only on certain sites. Claude in Chrome is installed from the Chrome Web Store. On Enterprise plans, admins can manage it in Organization Settings and limit it to approved domains, and Anthropic provides an admin setup guide. She should plan around the limits stated at general availability on August 26, 2026: Claude in Chrome did not yet run on other Chromium browsers or on mobile, so those colleagues need Chrome. Staff who want Claude to work with files on their computer or with other applications still need the Claude desktop app.